SCIM provisioning is available on the Claude Enterprise plan and keeps an organization's membership and groups in sync with its identity provider (IdP). The IdP connects to the Enterprise organization through the WorkOS integration. Two things come across that connection: members from the SCIM directory, and the SCIM groups that have been pushed from the IdP to WorkOS. Those groups matter because group membership determines which capabilities members with custom roles can access, along with group spend limits.